Adding a credential to an existing Claude Tag bundle is a POST request to `/v1/organizations/claude_tag/bundles/{bundle_id}/credentials`. From Go, the bundle is identified by a `bundleID` string, the request details travel in a struct of type `anthropic.BetaOrganizationClaudeTagBundleCredentialNewParams`, and the answer arrives as `*anthropic.BetaClaudeTagBundleCredential`. The Anthropic Go SDK call that does this is the beta method `New` on `client.Beta.Organization.ClaudeTag.Bundles.Credentials`.

```go
// params has type anthropic.BetaOrganizationClaudeTagBundleCredentialNewParams
cred, err := client.Beta.Organization.ClaudeTag.Bundles.Credentials.New(ctx, bundleID, params)
```